An Admin API key isn't what you use to create and manage Claude Platform user profiles, the per-customer records behind request attribution. The credential required is an access token that meets three conditions: it is for the organization that serves your end customers, it has the `workspace:developer` scope, and it holds the developer role or higher. Workload Identity Federation is one way of obtaining a token like that.